# Prompt review: two scheduled digests for Claude Tag

A colleague drafted two Slack messages to post in their own channel with Claude (Claude Tag, addressed as `@Claude`). Here are the drafts and the review comments.

**Draft 1**

```text
@Claude keep an eye on the announcement channels for me.
```

The goal is sound, since Claude Tag can watch channels you don't follow and post a digest in yours. The draft names neither the channels nor a topic, though, and the watch stays useful when it has both. It also says nothing about quiet days; skipping them keeps your channel readable. Suggested revision:

```text
@Claude watch #product-announce, #eng-announce, and #design-announce. Once a day, post here anything relevant to the billing migration. Skip days with nothing.
```

With this version you read at most one post a day instead of skimming three channels.

**Draft 2**

```text
@Claude every Friday at 3pm, post a digest of this channel.
```

Three changes are needed. First, "3pm" carries no timezone, and Claude Tag schedules run in UTC, so the message should state one. Second, the digest has no definition of stalled work; a concrete threshold, such as five days without movement, brings stalled items up without your asking. Third, nothing lets finished items leave the list. Suggested revision:

```text
@Claude every Friday at 3pm Pacific, post a digest of this channel: what closed this week, what's still open, and what hasn't moved in five days. Skip anything with a ✅ reaction.
```

Once this is scheduled, reacting ✅ to something you consider done drops it from the digest.